Claude Code ships with an MCP client built in. MCP stands for Model Context Protocol, and the client is the part of Claude Code that connects to MCP servers, which supply tools, resources or integrations. A developer who attaches servers through this client expands what Claude can do in Claude Code and can shape the development workflow around the services that a project depends on.